**Questions and answers: compaction summaries on the Claude API**

*What is compaction for?*
Compaction, the `compact_20260112` context edit, condenses older conversation into a model-generated summary when the context passes a trigger. It is a general-purpose tool for a lean window, treating dialogue and tool results together. An agent that would otherwise hit a limit or drown in accumulated tokens can continue working.

*What tends to survive in the summary?*
Task-central facts usually do. For a research agent comparing model organisms, those are the lifespan figures it noted, which organism is which, and the major comparisons. A single cell in an appendix table or a heterogeneity statistic usually drops out.

*Will the summary be available in the next session?*
No. Cross-session persistence is outside what compaction provides, and so is word-for-word accuracy on specifics.

*What does the default prompt say?*

> You have written a partial transcript for the initial task above. Please write a summary of the transcript. The purpose of this summary is to provide continuity so you can continue to make progress towards solving the task in a future context, where the raw history above may not be accessible and will be replaced with this summary. Write down anything that would be helpful, including the state, next steps, learnings etc. You must wrap your summary in a `<summary></summary>` block.

*Can I add one sentence to that prompt through `instructions`?*
Not as an addition. Whatever goes into `instructions` becomes the entire summarization prompt, and the default text is no longer used. A developer who sets the parameter must supply the full framing.